Your Anthropic account team is the contact for requesting access to self-hosted Claude Managed Agents. A separate path exists for members of a Claude Console organization that already has access: they sign in to the Claude Console at https://platform.claude.com and switch to that organization.